If a user leaves a demand letter's tone, response window, marking or signer blank, Claude is instructed to ask again instead of falling back on a practice-level default. Those four answers govern both the rest of the intake and the later draft; they are gathered before the core questions and saved under `## Posture`, ahead of `## Parties`. The rule comes from the "Posture for this matter" step of the demand-intake skill in Anthropic's claude-for-legal litigation-legal plugin.